A shipyard's engineering assistant runs hull stress analyses that take minutes. Once one completes, the developer has two open call IDs, one for the analysis and one for Claude's request to wait, and isn't sure which gets the numbers.

With async tools on the Claude Messages API, each ID gets its own `tool_result` block. The `wait` call, which Claude makes when it has nothing else to do or say until a result arrives, is answered under its own ID with short text. The analysis outcome goes under the slow call's `tool_use_id`:

```json
{ "role": "user", "content": [
  { "type": "tool_result", "tool_use_id": "toolu_02", "content": "A result arrived." },
  { "type": "tool_result", "tool_use_id": "toolu_01", "content": "All sections within limits." }
] }
```

Here `toolu_02` is the `wait` call. `toolu_01` is the analysis, first answered with `status: "running"` and now ended by this block. The pattern requires Claude Opus 4.8 or a newer model.